**Side by side: the connect token and the setup token**

An MCP tunnel in Claude Enterprise lets claude.ai members reach a private Model Context Protocol (MCP) server through a few containers that run in the organization's network. Each tunnel involves two tokens that are easy to confuse.

| | Connect token | Setup token |
|---|---|---|
| Used by | `tunnel-client`, the tunnel client | `setup`, the setup component |
| Purpose | Opening outbound connections to Anthropic | Adding a certificate authority (CA) to the tunnel |
| What depends on it | The connection that carries Claude's requests | Anthropic's ability to verify the proxy's server certificate |
| After its handler leaves | Replace it | An Owner revokes it, then the tunnel's CAs are checked |

The connect token belongs to the traffic path. `tunnel-client` dials out from your network and remains connected, and when a member uses the connector, Claude's request travels in over that existing connection.

The setup token belongs to the trust path. `setup` generates a server certificate for the proxy (`mcp-proxy`) along with the CA that signs it, and the setup token is what allows it to add that CA to the tunnel. Later scheduled runs of `setup` renew the certificate.

The tokens share two properties. Neither one stops working because the person who created or deployed it has left the organization, which is why the last row of the table calls for deliberate action. Both also have expiry dates to track, as do the certificates.

Together, the connect token, the setup token, the CA and the server certificate are known as the tunnel credentials.